The effort keyboard shortcuts in Claude Code (`Shift+Up` or `Ctrl+X =` to raise the level, `Shift+Down` or `Ctrl+X -` to lower it) have extra conditions on cloud providers. They require Claude Code v2.1.354 or later and a model that is Fable 5.1 or later, or Opus, Sonnet, or Haiku at version 5.5 or later. Setting `CLAUDE_CODE_DISABLE_EXPERIMENTAL_BETAS` makes them unavailable there. Sessions that run through a Claude apps gateway don't get the shortcuts at all.